To save round trips, the author of a bike-rental company's release agent hopes to wake Claude and hand over test output in a single request instead of two.

Async tools on the Claude Messages API permit exactly that. One `user` message can hold the answer to Claude's `wait` call together with the late final result of an earlier call, the later `tool_result` block that lacks `status: "running"` and ends that call. With a `run_tests` tool, the message reads:

```json
{ "role": "user", "content": [
  { "type": "tool_result", "tool_use_id": "toolu_02", "content": "A result arrived." },
  { "type": "tool_result", "tool_use_id": "toolu_01", "content": "227 passed, 1 failed: test_login" }
] }
```

In this example the `wait` result (`toolu_02`) comes first, and the test outcome (`toolu_01`) follows it. The application leaves `wait` unanswered until the tests finish, and no request is open in the meantime. Models older than Claude Opus 4.8 return a 400 error for such a request.